Following an error message, a freelance translator on Ubuntu installed the missing packages and added himself to a group, all while the Claude window stayed open. The complaint about missing requirements is still there, and he wonders whether the commands failed.

They may well have worked. The Claude desktop app on Linux (beta) checks the requirements for Cowork only once, at launch. Cowork is the part of the app for longer agentic work, and on Linux it needs hardware virtualization, QEMU and UEFI firmware packages, and membership in the `kvm` group. An app that is already running doesn't check again.

Each kind of change has its own follow-up. After installing packages, he restarts the Claude desktop app. After joining the `kvm` group with `sudo usermod -aG kvm $USER`, he logs out and back in, then launches the app again.